A network engineer has sent a test `OPTIONS` request to his team's MCP connector server and is staring at the output, unsure whether it counts as a pass for the Claude for M365 Office add-ins. The request was this CORS preflight:

```bash
curl -si -X OPTIONS https://mcp.example.com/mcp -H "Origin: https://pivot.claude.ai" -H "Access-Control-Request-Method: POST" -H "Access-Control-Request-Headers: content-type,mcp-protocol-version"
```

Three things must all be true of the response. The status is 2xx. `Access-Control-Allow-Origin` is `https://pivot.claude.ai` or `*`. `Access-Control-Allow-Headers` covers every name he sent, here `content-type` and `mcp-protocol-version`. If he adds `authorization`, it must be listed explicitly, because the `*` wildcard doesn't cover that header.

A pass proves only the preflight. The server's responses to the actual `POST` requests need CORS headers of their own, and the browser discards any response that lacks them.